**I keep mistyping long file paths in Claude Code, and honestly I can't remember half the commands either. Do I need a cheat sheet taped to my monitor?**

Two built-in shortcuts do that job. For paths, type **@** and then press **Tab**, and Claude Code autocompletes the file path, so you don't have to spell out every directory by hand.

For commands, type **/** and pause. Claude Code then shows the full list of commands. Try it now and scan for entries you didn't know about; `/init`, `/rewind` and `/plugin` are examples of the slash commands that Claude Code offers.

To keep them straight: @ followed by Tab is for files, and / followed by a pause is for commands.